Retail and commercial banking is one of four sectors covered in Anthropic's guide "Claude for the financial industry." The guide says Claude can reduce turnaround times for underwriting and improve coverage ratios in this sector. Its illustrative use cases are branch P&L (profit and loss) reporting, branch policy and procedure lookup for frontline staff, and deal origination pitches.